**Why is Claude Code complaining about `installed_plugins.json`? The problem seems to be with our org's marketplace, so I assumed my installed plugin list had nothing to do with it.**

The two are connected. Before Claude Code replaces your marketplace (a catalog it installs plugins from) with the one your organization declares in managed settings, it reads `installed_plugins.json`. When that read fails, the replacement can't go ahead, and you get this message:

```text
The list of installed plugins (installed_plugins.json) could not be read, so marketplace "<name>", which managed settings declare, cannot be taken back from another source
```

The cause is therefore the unreadable file. Running `claude plugin list` in your shell is the first step toward finding out what is wrong with it.